Priya runs a small ceramics studio and wants to post on X (Twitter), but she has no feel for what pottery enthusiasts there talk about or how they phrase things. She needs help with two jobs: understanding the community, and then writing posts that fit it.

X Content Intelligence, a plugin listed in the Claude marketplace, covers both. According to its listing, the plugin scrapes X for insights, analyzes community trends and tone, and generates content that matches what it found. The content it produces takes three forms: posts, replies and content calendars. The listing says the plugin is powered by Apify.

For Priya, the sequence follows that description. She adds X Content Intelligence to Claude from its marketplace page, has the pottery community's trends and tone analyzed, and then asks for posts, replies or a content calendar written to match.